Shortened session length, which sets a maximum session length for all Claude users in an organization, is enabled in an Enterprise organization as follows:

1. Log in as an Owner, a Primary Owner, or a member with a custom role that has Identity & Access set to "Can manage."
2. Locate the Security section.
3. Click "Enable" next to Shortened session length, then select a duration from the dropdown.
4. Click "Enable" to confirm the selection.

Existing sessions older than the selected duration expire immediately.